**Q: I use "END" as a stop string in the Claude API. If Claude happens to write that word while reasoning, will my response get cut off before the answer?**

It won't. The API matches `stop_sequences` only outside thinking. A sequence that Claude writes while it thinks doesn't end the response. Take this request fragment for Claude Sonnet 5:

```json
{
  "model": "claude-sonnet-5",
  "thinking": {"type": "adaptive"},
  "stop_sequences": ["END"]
}
```

If "END" appears during thinking, Claude Sonnet 5 keeps going. The match counts once the string appears outside thinking. This also means a stop sequence can't be used to cut reasoning short. For a hard limit on output, set `max_tokens`, which covers thinking and text together.